**New to this! I open PowerPoint in Safari, sign in to the Claude add-in, and next morning I'm signed out again. Is Safari the problem, or my privacy settings?**

It could be either. In Office on the web, three things are likely to cost you the Claude for M365 sign-in.

Safari keeps an embedded site's storage only until the browser quits, so the sign-in is likely to be dropped each time you quit Safari. Separately, browsers treat the add-in's storage as third-party, so a browser setting or policy that blocks third-party cookies or site data is likely to stop the sign-in from being saved at all. Finally, if you work in a private browsing window, closing it is likely to remove the sign-in.